While writing a small HTTP wrapper for her team's security tooling, Fatima has to decide which headers to mark as mandatory on the request that replaces the secret signing their event deliveries. Two headers have similar names, and she is unsure whether both are needed.

The request is the Claude API's `POST /v1/organizations/webhooks/{webhook_endpoint_id}/regenerate_signing_secret`, for organization webhook endpoints. On it, `anthropic-version` is an optional string. `anthropic-beta` is an array of beta values, and it must include `webhooks-2026-10-07`; leaving that out produces a `404`, as though the API did not exist. A request that sets both looks like this:

```
anthropic-version: 2026-10-21
anthropic-beta: webhooks-2026-10-07
```

Fatima's wrapper can treat the version header as optional and always send the beta value. Organization webhook endpoints are in beta, are turned on per organization by Anthropic, and exclude organizations with HIPAA readiness enabled.